`AWS_REGION` and `AWS_DEFAULT_REGION` both can supply the region to an SDK client for Claude in Amazon Bedrock (`bedrock-mantle`). The region is normally passed when the client is created or set in `AWS_REGION`. With neither present, every SDK except Java tries `AWS_DEFAULT_REGION`. The Java SDK looks at the environment only when `BedrockMantleBackend.fromEnv()` is called. That method relies on the default AWS Region provider chain, which also checks the AWS config file and EC2 instance metadata.